Unresolved questions about a feature each need someone to answer them, so one product requirements document format tags every such question for engineering, design, legal or data and gathers them under Open Questions. Hard deadlines, dependencies and phasing get a heading of their own, Timeline Considerations. This format belongs to write-spec, a skill in the product-management plugin of Anthropic's anthropics/knowledge-work-plugins repository.